A member's effective spend limit and current spend can arrive inside the response to a denied spend limit increase request in the Claude API's beta organization API. The data has the shape of one per-member row from the `GET /spend_limits/effective` report: `amount`, `currency`, `period` and `period_to_date_spend`, together with `actor`, `scope`, `source`, `spend_limit_id` and `auto_raise`. The row's type is `BetaSpendSummary`, and it sits in the nullable `spend_summary` field of `BetaSpendLimitIncreaseRequest`.